**I built our design system at claude.ai/design and figured it would carry over by itself. It isn't listed under + > Design system. Where did it go?**

It doesn't appear automatically. A design system created in standalone Claude Design, at claude.ai/design, has to be migrated before it shows up in the + > Design system menu. You do the migration from the Artifacts page, and the guide "Migrate from standalone Claude Design" explains it.

It's worth doing before you prototype. A design system stores your colors, type and components in one place in Claude, and Claude Design uses it to build prototypes from your product's real buttons and forms. Without your components, Claude draws its own versions that merely resemble them.